The policy-monitor skill in Anthropic's claude-for-legal repository, which checks a company's AI policy against its practice, lists the situations in which it should be used. It is meant to trigger when a user says "policy sweep", "does our AI policy cover this", "we want to start doing X — does the policy need updating" or "run the policy monitor". It is also meant to run on a recurring schedule. The skill is part of the ai-governance-legal plugin.